# Worked example: tracing a claim through Acme Insurance's sample manual

The file `cost_optimization/assets/policy_manual.md`, in Anthropic's `claude-cookbooks` GitHub repository, is sample data: an auto claims adjudication manual for a fictional company called Acme Insurance. Its final part sets out state-by-state claim deadlines, clock management rules, record retention and complaint handling. Every figure below is the manual's own sample content, not authoritative guidance.

Suppose a claim comes from a state that the manual's deadline table does not list.

1. **Pick the row.** The manual says to apply the default row: acknowledge FNOL (the initial report of the claim) in 15 days, begin investigating in 15 days, accept or deny within 30 days from proof, pay within 10 days of acceptance, and send status letters every 30 days. Days are calendar days from receipt unless noted.
2. **Start the clock.** Under the manual's rules, the "proof of claim" clock begins once all documentation reasonably necessary to decide has arrived, not at FNOL.
3. **Handle a delay.** If no decision is possible within the statutory window, the adjuster sends a written status or delay letter giving the specific reason and the additional time needed.
4. **Log a complaint.** Should the insured complain in writing, the manual has it entered in the Complaint Register within 24 hours and escalated to the Claims Supervisor.
5. **Keep the file.** After closure, the manual retains the claim file for 7 years. A bodily injury claim involving a minor is kept 10 years, measured from the minor's 18th birthday, and a litigation-hold notice suspends all destruction.